**Since `tab_id` stays snake_case in the TypeScript browser toolset, the screenshot result uses `media_type` too, right?**

It doesn't. On `BetaScreenshotResult`, the value returned by a driver's `screenshot` member in Claude's SDK browser toolset (beta), the image type field is `mediaType` in TypeScript and `media_type` in Python. The example driver sets it to `"image/png"` and fills `data` with the base64-encoded PNG. In TypeScript:

```typescript
return { data: await this.backend.pngBase64(input.tab_id), mediaType: "image/png" };
```

And in Python:

```python
data = self.backend.png_base64(input.tab_id)
return BetaScreenshotResult(data=data, media_type="image/png")
```

So one TypeScript line mixes both styles, with `input.tab_id` on the way in and `mediaType` on the way out. The `backend` object, along with `pngBase64` and `png_base64`, is your own wrapper around an automation library such as Playwright.